**How an attached memory store is represented**

A memory store that is attached to an agent session counts as one of that session's resources in the Managed Agents beta of the Claude API. Fetching it by session ID and resource ID through Get Session Resource yields the object type dedicated to attached memory stores. That type is named `BetaManagedAgentsMemoryStoreResource`, and it sits alongside separate return types for GitHub repositories and files.